A seeding script run twice against the same Claude Managed Agents memory store (public beta, persistent text files shared across sessions) gets a `409` the second time, because the path it writes to is already taken. The error body identifies the existing memory through `conflicting_memory_id`. This response is `memory_path_conflict_error`, and in the Python SDK it comes from `client.beta.memory_stores.memories.create`:

```python
# store is an existing memory store
client.beta.memory_stores.memories.create(
    store.id, path="/formatting_standards.md", content="Dates are ISO-8601.",
)
# Same path again: 409 memory_path_conflict_error
client.beta.memory_stores.memories.create(
    store.id, path="/formatting_standards.md", content="Dates are ISO-8601.",
)
```